**Questions and answers: what a Managed Agents update does to each field**

These answers cover `POST /v1/agents/{id}`, the call that updates an agent in Claude Managed Agents.

*Do I have to resend the whole agent?*
No. Any field missing from the request keeps its stored value.

*What happens to `model`, `system`, `name` and `description` when I send them?*
These are the scalar fields, and the value you send replaces the stored one.

*Can I blank one out?*
Two of them. Sending `null` clears `system` or `description`. Neither `model` nor `name` can be cleared.

*Can I append a single entry to `skills`?*
The array fields `tools`, `mcp_servers` and `skills` have no append behavior. The list in the request takes the place of the stored list, so include the entries you want to keep. This body empties two arrays, removes the description and leaves everything else alone:

```json
{"skills": [], "mcp_servers": null, "description": null}
```

*If I send a `model` object, do its unmentioned fields survive?*
Only `effort`, the effort level, can survive, and only while the model `id` stays the same. In that case an omitted `effort` keeps its stored level. With a different `id`, an omitted `effort` resets to the new model's default.

*And `inference_geo`?*
That field pins the geography that serves the agent's model requests, and it is replaced along with the object like every `model` field other than `effort`. Suppose an agent stores `{"id": "claude-opus-5-6", "effort": "high", "inference_geo": "us"}` and receives this update:

```json
{"model": {"id": "claude-opus-5-6"}}
```

Afterward the effort level is still `high`, but the `"us"` pin is gone. Leaving `model` out of the request entirely would have preserved both.